**Exact strings for a result-status column**

*Designing a table that records how each request in a Claude message batch turned out. PHP SDK. I've drafted `success`, `failed`, `cancelled`. What are the real values?*

None of those three match. On each entry from `resultsStream()`, the property `$entry->result->type` is one of four strings: `'succeeded'`, `'errored'`, `'canceled'` (one l) and `'expired'`. Your draft also lacks a slot for `'expired'`. A tally that covers all four looks like this:

```php
$counts = ['succeeded' => 0, 'errored' => 0, 'canceled' => 0, 'expired' => 0];

foreach ($client->messages->batches->resultsStream($batch->id) as $entry) {
    $counts[$entry->result->type]++;
}
```

Keep these separate from `processingStatus`, which belongs to the batch as a whole and is the field you poll until it equals `'ended'`.